# Design note: handling responses from the Create Workspace endpoint

Our provisioning tool calls the Claude API's `POST /v1/organizations/workspaces` endpoint to create Workspaces. This note describes how the tool sorts the responses.

**Success.** A 200 response is a Workspace object, recognizable by `type: "workspace"`. The tool saves `id`, a string such as `wrkspc_01AbCdEfGhJkLmNpQrStUvWx`, as its handle for the Workspace. It records the other fields as returned: the descriptive ones (`name`, `display_color`, `tags`), the timestamps (`created_at`, `archived_at`), and the configuration values (`compartment_id`, `data_residency`, `external_key_id`, `user_profile_id`). The fields `archived_at`, `external_key_id` and `user_profile_id` can be null, so their columns accept null.

**Errors specific to the endpoint.** Create Workspace names these in `error.details.error_code` of the response body, and the tool dispatches on that value. The HTTP status alone is too coarse. For example, `access_transparency_required` and `user_profile_not_found` both arrive with status 400.

- For `access_transparency_required`, the request needs Access Transparency, which is off, and the request can't switch it on. The tool shows the error's `message` to the operator unchanged, because that text says what to do next.
- For `user_profile_not_found` (HTTP 400) and `sandbox_egress_restricted` (HTTP 403), the tool logs the code, the status and the response body, and hands the case to the operator.

The endpoint has further codes, which cover External Key validation, the Workspace Policy and incomplete creation, and each one gets its own branch.

**General errors.** Like any API method, Create Workspace can also return the general HTTP errors. The dispatcher therefore ends in a default branch for any failure that matches none of the endpoint's own codes.